**Q: We've been on the Claude Team plan for months already. If we join Claude Startups, we get the free year on top, right?**

Not according to the terms Anthropic published on October 6, 2026. Claude Startups, Anthropic's program for founders building companies on Claude, offers a free year of Claude Team, but that benefit is described as being "for companies new to Team." A company already on the Team plan falls outside that wording. For companies that do qualify, the free year covers up to five Premium seats. Anthropic values the full five-seat version at $6,000, based on $100 per seat per month billed annually, and notes that the actual value depends on the number and type of seats.